**Why the package goes out before the listing**

Before a package-based Model Context Protocol (MCP) server can be listed, its package has to be available somewhere else. A TypeScript server distributed as an npm package, for instance, is pushed to npm first and registered second. The reason is that the listing service keeps descriptive metadata and never the artifacts themselves. That metadata-only service is the MCP Registry, which is in preview.